**The `MODEL` constant in the orchestrator-workers recipe**

`MODEL` is the model configuration constant in the Python code of the Claude Cookbook orchestrator-workers recipe, published December 19, 2024. It is set to `claude-sonnet-5-5`, which the recipe describes as fast and capable. The same model serves both roles: the orchestrator, which plans the subtasks, and the workers, which carry them out.

```python
MODEL = "claude-sonnet-5-5"  # Fast, capable model for both orchestrator and workers
```